**What the Anthropic SDK does with a projected service account token**

The Anthropic SDK takes care of two jobs for a Kubernetes pod that uses Workload Identity Federation (WIF) with the Claude API. First, it reads the projected service account token, a cluster-signed JWT, from disk each time it performs a token exchange. Second, it refreshes the Anthropic access token automatically. Both behaviors depend on the pod's environment holding the WIF settings: `ANTHROPIC_IDENTITY_TOKEN_FILE`, `ANTHROPIC_FEDERATION_RULE_ID`, `ANTHROPIC_ORGANIZATION_ID`, `ANTHROPIC_SERVICE_ACCOUNT_ID` and `ANTHROPIC_WORKSPACE_ID`.